**Do PDFs go in an image block too?**

*I already send JPEGs to the Claude API as base64 from Python. For a PDF, do I reuse the image block and only swap the data?*

A PDF goes in a different block, called a document block, whose `type` is `"document"`. When you send the PDF itself as base64 (the file written as text inside the request), also set `media_type` to `application/pdf`:

```python
import base64

with open("model-card.pdf", "rb") as f:
    pdf_data = base64.standard_b64encode(f.read()).decode("utf-8")

content = [
    {
        "type": "document",
        "source": {
            "type": "base64",
            "media_type": "application/pdf",
            "data": pdf_data,
        },
    },
    {"type": "text", "text": "What are the key findings in this document?"},
]
```

Base64 is one of three choices. The document block's `source` can also hold the PDF's public URL or the file ID from an earlier Files API upload.